**Questions and Answers on the Chrome DevTools Plugin for Claude**

*What connects Claude to the browser?*
The Claude marketplace listing for Chrome DevTools MCP names two technologies: Puppeteer and the Chrome DevTools Protocol. Through them, the listing says, Claude gets full DevTools capabilities.

*How does a developer use the plugin?*
A developer asks Claude to interact with an application that is running in Chrome. One example prompt in the listing is "Open my app at localhost:3000 and click the login button". Two others are "Check the console for errors after submitting the form" and "Take a screenshot of the homepage on a mobile viewport".

*Which interactions can it automate?*
Six kinds are listed: navigating pages, clicking, typing, filling forms, uploading files and handling dialogs. The login example above uses two of them, since Claude navigates to the address and then clicks a button.

*What does it offer for diagnosing performance?*
To find bottlenecks, the points that hold a page back, the Chrome DevTools plugin records both performance traces and memory snapshots. It also runs Lighthouse audits.

*Does it supply anything beyond recordings and audits?*
Yes. The listing states that the plugin delivers "actionable performance insights including CrUX field data," so CrUX field data forms part of the insights it provides.